A deputy general counsel about to circulate a draft policy fix wants to know what document he will receive.

From the `policy-redraft` skill in the regulatory-legal plugin of Anthropic's claude-for-legal repository, the output is a Policy Redraft Memo. It opens with a work-product header and a reviewer note. It then identifies the gap, the regulation and the policy, with the status "PROPOSAL — not yet reviewed or approved". A Bottom line follows in three sentences: what the gap is, what the redraft does and what needs review. Next come the marked-up policy sections and a change summary table with these columns:

```
| # | Provision | Current | Proposed | Why | Verify |
```

The memo ends with a before-applying checklist and a list of next-step options. The status line tells recipients that nothing in it has been approved.